Marinas pull weather briefings from a Claude-powered service every few minutes. Its developer wants no long-lived hole in the record of Anthropic staff access when she adds customer protections, and her first idea is to change the live workspace in place.

A new workspace serves her goal better. Turning on Enterprise Frontier Safeguards (EFS) turns on Access Transparency, the Compliance API record of Anthropic personnel's access to your data. In a workspace that already carries traffic, requests sent soon after Access Transparency turns on can stay uncovered for as long as they're kept. Moving the marinas' traffic to a new workspace avoids that lasting gap.

One delay remains: even a new workspace can take up to 2 hours to start recording. These rules cover companies offering EFS on Claude Platform, Claude Platform on AWS, and Claude Models on Google Cloud (Anthropic managed).